**Events dated during our off period appeared in the Activity Feed. Bug?**

*I thought nothing gets recorded while the Compliance API is disabled. After re-enabling it, we see Access Transparency events from the days it was off.*

That is expected behavior. Access Transparency events are handled differently from ordinary Activity Feed events in Anthropic's Compliance API. If your organization is enrolled in Access Transparency, those events keep being recorded while the Compliance API is off, although you can't read them during that time. Once it's on again, the Activity Feed (`GET /v1/compliance/activities`) returns them.

Your assumption holds for ordinary activity: it isn't recorded while the Compliance API is off, recording resumes only from the point of re-enabling, and the missed activity can't be recovered.